Samuel's chat client asked a server for New York's weather, and the server replied that it first needed the user's GitHub username. The user typed "octocat", and Samuel is about to resend his original message unchanged apart from the answer.

One more change is mandatory. In Model Context Protocol (MCP) version 2026-07-28, a result with `"resultType": "input_required"` means the tool call needs additional input. The client retries `tools/call` with the tool's `name` and `arguments`, adds `inputResponses`, and includes `requestState` if the server provided one. The retry's JSON-RPC `id` MUST differ from the initial request's, so an original `id` of 2 becomes 3 here:

```json
{
  "jsonrpc": "2.0",
  "id": 3,
  "method": "tools/call",
  "params": {
    "name": "get_weather",
    "arguments": { "location": "New York" },
    "inputResponses": {
      "github_login": {
        "action": "accept",
        "content": { "name": "octocat" }
      }
    },
    "requestState": "eyJsb2NhdGlvbiI6Ik5ldyBZb3JrIn0..."
  }
}
```

The required `_meta` fields are omitted above but MUST be sent.